Parallel tool use gives developers on Claude Platform three kinds of control over parallel tool calls: enabling them, formatting them and disabling them. A tool call is Claude's request to run one of the developer's tools, and parallel calls are ones made alongside each other. The topic also includes guidance on message history and troubleshooting for parallel calls.